**How to add `input_examples` to a Claude tool (Messages API, Python SDK)**

Input examples are sample arguments that you attach to a tool so that Claude sees what valid calls look like.

1. Check the kind of tool. User-defined tools accept `input_examples`, and so do some Anthropic-schema client tools, a category of tools declared by a date-versioned `type`. Only part of that category supports the field.

2. Place the field at the same level as `name`, `description` and `input_schema`:

```python
client = anthropic.Anthropic()

response = client.messages.create(
    model="claude-opus-5-6",
    max_tokens=1024,
    tools=[
        {
            "name": "get_weather",
            "description": "Get the current weather in a given location",
            "input_schema": {
                "type": "object",
                "properties": {
                    "location": {
                        "type": "string",
                        "description": "The city and state, e.g. San Francisco, CA",
                    },
                    "unit": {
                        "type": "string",
                        "enum": ["celsius", "fahrenheit"],
                        "description": "The unit of temperature",
                    },
                },
                "required": ["location"],
            },
            "input_examples": [
                {"location": "San Francisco, CA", "unit": "fahrenheit"},
                {"location": "Tokyo, Japan", "unit": "celsius"},
                {"location": "New York, NY"},
            ],
        }
    ],
    messages=[{"role": "user", "content": "What's the weather like in San Francisco?"}],
)
```

3. Vary the examples. Here `location` is required and `unit` is optional, so the New York entry leaves `unit` out. Claude reads these objects in its prompt alongside the schema, where they indicate when to include optional parameters, what formats to use, and how to structure complex inputs.

4. Validate every example against `input_schema` in your own code. Each one must conform. The API usually rejects an invalid example with a 400 error, but that check is not guaranteed. In some cases, such as a schema that uses `pattern`, the API skips it and the invalid example is shown to Claude.